A backend developer at a bakery chain validates everything his Python agent does against one three-value list of job states. Validation fails the first time the agent drops a job from its plan.

The Claude Agent SDK for Python uses two different sets of values for task status. The `status` input of `TaskUpdate`, the tool that patches a task, accepts a fourth value, `"deleted"`. The tools that read tasks, `TaskGet` and `TaskList`, return only the other three. He needs two types:

```python
from typing import Literal

UpdateStatus = Literal["pending", "in_progress", "completed", "deleted"]
ReadStatus = Literal["pending", "in_progress", "completed"]
```

The first applies to `TaskUpdate` input, where `status` is also optional. These tools are available by default only on Claude Opus 4.7, Claude Sonnet 4.6, Claude Haiku 4.5, and earlier models (Claude Code v2.1.268 and later); other models require opting in.